An organization has a limit on its active API keys, and reaching that limit can block an attempt to reactivate a disabled key. In that situation the Claude API's Enable API Key call (`POST /v1/organizations/api_keys/{api_key_id}/enable`) responds with HTTP 400. The response body names the cause in `error.details.error_code`, which is set to `org_api_key_limit_exceeded`.